More than 3,000 employees, from data scientists and AI consultants to planners, platform engineers, and corporate functions, have Claude Enterprise as their productivity layer. A separate production layer consists of agents built on the Claude Agent SDK. Together these form the two tracks along which Claude runs across JAKALA, the Milan-headquartered data and AI company profiled in an Anthropic customer case study.